**Q: Single host, Docker Compose, Claude Enterprise MCP tunnel behind a forward proxy. Quick connection check?**

From the deployment directory, run:

```bash
docker compose logs tunnel-client | grep -E "relay authenticated|at capacity"
```

The command filters the tunnel client's log down to two kinds of line. You want to see `relay authenticated` lines, which mean that Anthropic accepted the connect token, and those lines must list your route names. You don't want any `at capacity` line; the check passes only when none appears.

This tells you that the client is connected, but a client that bypasses the forward proxy and reaches Anthropic directly passes too. The tunnel client's `doctor` command is what shows the path that it takes.